404 from the beta Admin API endpoint `POST /v1/organizations/users/{user_id}/sign_out`, which signs a Claude Enterprise member out everywhere, means that the organization has no member with the given ID. The endpoint answers 400 instead in two other cases: the `id` in the path doesn't start with `user_`, or the request omits the `anthropic-beta` value. For the omitted value, the error message names what to send:

```
anthropic-beta: admin-user-sign-out-2026-10-08
```